**We preinstall nothing, and the agent only calls one internal API. Should I flip on package manager access anyway, just in case?**

Leave it off. When a Claude Managed Agents (beta) environment with `limited` networking has no `packages` field, keep `allow_package_managers` at its default of `false` and put only the hosts the agent needs in `allowed_hosts`. Turning the flag on opens public registries and code hosts, and because access is granted per host, those hosts can take uploads. A prompt injection (instructions hidden in untrusted input the agent reads) could use them to copy files out. A minimal Python setup:

```python
environment = client.beta.environments.create(
    name="inventory-lookup",
    config={
        "type": "cloud",
        "networking": {
            "type": "limited",
            "allowed_hosts": ["inventory.example.com"],
        },
    },
)
```